Suppose an operations agent can reach tools for ticketing, billing, inventory and reporting, but a question about a late shipment needs only one or two of them. Putting all of those schemas in context upfront fills it with definitions that go unused. On the Claude API, Claude can instead look through the full set and bring in just the schemas that matter for that question. The feature that provides this behavior is called tool search.